# Routes and access controls in Claude Desktop on 3P

A route tells traffic which way to travel. A network access control decides what may be reached at all. Several managed-configuration keys in Claude Desktop on 3P deal with networking, and an administrator needs to know which kind each one is.

`egressProxyUrl` (since version 1.44121.1) is a route. It directs the app's and the agent's traffic to an HTTP proxy and replaces the operating system's proxy settings for that traffic. Requests fail when the proxy can't be reached, with no direct connection as a fallback, but the key is still not a network access control.

`egressProxyPacUrl` hands the proxy decision to a proxy auto-config (PAC) file, and that file's answers can leave traffic unproxied. For the inference endpoint, the file should return an HTTP `PROXY host:port`, since `DIRECT`, or `SOCKS` alone, results in no proxy. Listing `DIRECT` after a proxy has a wider effect: while that proxy is down, new Code sessions bypass it entirely. Code sessions can also bypass it host by host where the answer is `DIRECT`, for plugin marketplaces and the GitHub hosts `api.`, `codeload.`, `uploads.` and `gist.github.com`. For `github.com` and other subdomains, the bypass requires `DIRECT` for it and all four of those hosts.

`workspaceVmIpv6Enabled`, which gives the workspace VM an IPv6 address, is not an access control either. The key that decides which hosts Claude's tools can reach is `allowedEgressHosts`. It works by host name over either protocol and does not take IPv6 addresses. Administrators should confirm that their network filters the allowed hosts over IPv6 the way they intend.